How urgent is a change between two Claude Messages API requests? The cached token count answers that. When `usage.cache_read_input_tokens` is low or zero, the developer should fix whichever part changed: model, system prompt, tools or messages. A high count is the uncommon case, where an earlier `cache_control` breakpoint still hit because the change happened late in the prompt; correcting it is worthwhile, though the impact is low. Cache diagnostics flags both cases with a `*_changed` value in `cache_miss_reason.type`.